AI Fluency for Builders, a Claude Academy course, is organized into six modules in this order:

1. Introduction and AI Fluency framework (2 lessons)
2. How AI works (1 lesson)
3. The 4D framework for builders (2 lessons)
4. Discernment for builders (2 lessons)
5. Tying it all together (1 lesson)
6. Wrapping up (2 lessons)

The "4D" in the third title refers to the four competencies that the course teaches: Delegation, Description, Discernment and Diligence.